A solo developer named Tomasz is making a study-planner app on top of Claude. He has started writing his own code to format messages for an outside tool server and read its replies, and that plumbing now takes more of his evenings than the planner itself.

With the Model Context Protocol (MCP), that work belongs to the MCP client, the component in his application server that talks to MCP servers. An MCP server is the program that provides tools. Whenever an application needs external functionality, the MCP client handles all the message passing and protocol details. Tomasz's code asks the client for the available tools or asks it to run one, and the client carries out the exchange with the MCP server. He can spend his time on the planner's application logic and still use external tools and services.